On a Linux workstation, a game developer asks Claude Code to compile a large project. The build swallows memory and the whole session stalls.

Claude Code 2.1.233 added a guard for this: memory cgroup support for Bash tool commands on Linux, controlled by the environment variable `CLAUDE_CODE_TOOL_MEMORY_LIMIT`. Its purpose is to keep a runaway build from stalling the session. The feature is opt-in, so he has to set the variable to get it.

He also wants control over how long fetched web pages stay cached in a session. The same release added `CLAUDE_CODE_WEBFETCH_CACHE_TTL_MS`, which configures the TTL (time to live) of the WebFetch session URL cache. The default did not change and is still 15 minutes.